**Q: I've been treating `totalTokens` on a finished subagent as everything it consumed, but the number looks low for a long run. Isn't it the sum for the whole run? Using the TypeScript Agent SDK.**

It isn't a sum. On a completed `AgentOutput`, the result the `Agent` tool returns for a finished task, Claude Code fills both `usage` and `totalTokens` from the subagent's final API request, not from the whole run. A subagent that made many requests still reports figures for the last one only.

The same scope applies to the fields inside `usage`. In particular, `usage.service_tier` is the service tier string the API reported on that final request, and it is typed `string | null`.